A cloud engineer's company uses Claude Platform on AWS. A colleague passed her a snippet that looks up one item attached to an agent session, but it points at `api.anthropic.com`, and she needs the address for her setup.

Get Session Resource, a Managed Agents beta endpoint, is reached on Claude Platform on AWS through a host that includes the AWS region. The path after the host and the two `anthropic-version` and `anthropic-beta` values match the direct Claude API example:

```bash
curl https://aws-external-anthropic.$AWS_REGION.api.aws/v1/sessions/$SESSION_ID/resources/$RESOURCE_ID \
    -H 'anthropic-version: 2026-10-21' \
    -H 'anthropic-beta: managed-agents-2026-04-01' \
    --aws-sigv4 "aws:amz:$AWS_REGION:aws-external-anthropic" \
    --user "$AWS_ACCESS_KEY_ID:$AWS_SECRET_ACCESS_KEY" \
    -H "x-amz-security-token: $AWS_SESSION_TOKEN" \
    -H "anthropic-workspace-id: $ANTHROPIC_AWS_WORKSPACE_ID"
```

She swaps the host, leaves those two headers untouched, and replaces the snippet's API key line with the AWS credential options.